**Which setting wins when several name an environment**

When more than one setting could supply a Slack channel's environment, Claude Tag checks them as the session starts and stops at the first match. It begins with the channel's own **Environment** setting, then a workspace channel rule (a rule that matches channel names), the workspace's **Environment** setting, an all-workspaces channel rule, the **Slack** page's **Environment** setting, and finally the organization's default environment. Rules drop out of this sequence for Slack Connect channels and other conversations without rules, and where the replaced setting is a member-limited or deleted self-hosted environment.